`title`, `readOnlyHint` and `idempotentHint` are optional fields of `ToolAnnotations`, the hints passed to the TypeScript Agent SDK's `tool()` through `extras.annotations`. `title` is a human-readable title for the tool and defaults to `undefined`. `readOnlyHint` defaults to `false`; `true` means the tool does not modify its environment. `idempotentHint` also defaults to `false`; `true` means repeated calls with the same arguments have no additional effect, which is only meaningful when `readOnlyHint` is `false`. Clients should not rely on these hints for security decisions.